**Q: If I'm only supposed to call Claude's usage report once a minute, won't a big paginated backfill take forever?**

The once-per-minute figure applies to sustained polling. The legacy Usage and Cost API for Claude Console organizations accepts more frequent requests in short bursts, and downloading paginated data is one such case, so a backfill can fetch its pages without waiting a minute between them.

A process that polls continuously should stay at one poll per minute. If the data feeds a dashboard that refreshes often, cache the results and serve the dashboard from the cache. Faster polling would gain little anyway, since usage data typically takes up to about 30 minutes, and sometimes longer, to appear.